A reporter covering education technology in India needs to separate what an AI exam tool has already done from what its makers intend. For Pratham's Claude-powered Anytime Testing Machine, the completed work reported in the Claude case study is more than 1,500 student assessments across 20 schools. The rest were plans. Pratham planned to expand the system to hundreds of thousands of students across India. Separately, its Second Chance program, which was serving 15,000 women preparing for the grade 10 exam, planned to migrate fully to the Claude-powered pipeline by the end of 2026. The reporter should therefore give 15,000 as the number of women served by Second Chance, not as a count of Claude-graded assessments.